Sales reps at Farah's software company keep typing follow-up questions under the bot's report without tagging it. She wants those replies answered, while edits, deletions and the bot's own posts are left alone.

In the Claude Cookbook's Slack data analyst bot, a thread reply continues the existing Claude Managed Agents session with no new mention. A Bolt for Python handler does the filtering:

```python
@app.event("message")
def on_thread_reply(event, ack):
    ack()
    thread_ts = event.get("thread_ts")
    if event.get("subtype"):
        return
    if not thread_ts or event.get("bot_id") or thread_ts not in thread_sessions:
        return
    threading.Thread(
        target=continue_session,
        args=(thread_sessions[thread_ts], event["channel"], thread_ts, event["text"]),
    ).start()
```

Calling `ack()` tells Slack that the event was received. The handler ignores events with a `subtype` (edits, deletes and others), a `bot_id`, no `thread_ts`, or a thread missing from `thread_sessions`, the dictionary that maps threads to session IDs. For the rest, `continue_session` runs on a background thread, sends the reply as a `user.message` event and relays the results.